**Q: What does the Supermetrics connector for Claude actually let a marketer do?**

Supermetrics is a European software startup that builds marketing data infrastructure for more than 200,000 businesses. Its Claude connector links Claude to a marketer's ad and analytics platforms. According to Anthropic's customer case study on Supermetrics, a marketer can ask Claude why a campaign underperformed and receive an answer pulled live from those platforms, where such a question once meant exporting data from a half-dozen platforms and rebuilding the report by hand. The connector also goes beyond answering: with approval, Claude can pause or adjust the campaign within that same conversation.